**The Add server menu in Claude Desktop on 3P**

The **Add server** menu, in the in-app configuration window of Claude Desktop on third-party (3P) deployments, lists built-in servers separately from remote templates. Built-in servers are MCP servers that ship inside the app. A remote template, such as Box or the Microsoft 365 remote connector, does something narrower: it only pre-fills the form for a server that runs outside the app.